A team behind a recipe app keeps staging and production in separate workspaces of one organization. Before each launch, a script sends the big system prompt from staging to warm things up, yet the first production request still processes everything fresh.

The cause is how Claude's prompt caching, the reuse of an already processed prompt prefix, is scoped. On the Claude API, Claude Platform on AWS, and Microsoft Foundry, caches are isolated between workspaces, and every workspace builds its own. A staging request therefore writes nothing that production can read, so on those three platforms the entry has to be written by a request from the production workspace.

The rule is different on Amazon Bedrock and on Claude Models on Google Cloud (Google managed), where isolation is by organization only. On no platform do separate organizations share a cache.